**List Telemetry Destinations (Claude API)**

List Telemetry Destinations is a Claude API endpoint, called as `GET /v1/organizations/telemetry_destinations`. It returns the telemetry destinations that belong to your organization, with the newest one first. Filtering is optional. A plain request lists the organization's destinations, and a request that names workspaces in the `workspace_ids[]` query parameter lists only the destinations that cover those workspaces.

```
GET /v1/organizations/telemetry_destinations
```